The controller at a commercial bakery chain sees one lump of Claude spend each month and wants it split between wholesale, retail and product development. The company's developer has been estimating the split from headcount, and nobody trusts the result.

Claude Enterprise has a beta feature for this called project tags. A project tag is a label that the organization puts on a claude.ai project, such as `cost_code` set to `CC-4410`. The developer tags each claude.ai project through the Admin API, and reports then group the organization's Claude Enterprise usage and cost by project tag.

Cost center is only one possible category. The bakery could track spend by product line, region or any other category it reports on. Requests to these endpoints use the beta header value `ce-project-tags-2026-10-09`, which the SDK and the `ant` CLI send automatically.